**Timeline: which Claude Desktop version brought which 3P change, August 20 to 25, 2026**

When an administrator of a third-party (3P) deployment sees different behavior on two computers, the app versions often explain it. Three releases from that week matter for sign-in and cost reporting.

**v1.34493.0 (2026-08-20).** Gateway device-code sign-in started to refresh silently, on the condition that the gateway also issued a refresh token. Before that, users were prompted to sign in again each time the access token expired.

**v1.37937.0 (2026-08-25).** The same sign-in flow began to display the signed-in account's email in place of the computer's login name, provided that the gateway returned an email. The Usage page also gained cost estimates, which were off by default. `inferenceModelPricingEnabled` showed an estimated cost next to token counts, priced at Anthropic list price. Two rate keys arrived with it: `inferenceModelPricing` for per-model rates, and `inferenceModelPricingMultiplier`, a number between 0 and 1 that scales every estimate. In this version the rate keys had no effect, and estimates used list price.

**v1.37937.1 (2026-08-25).** The two rate keys took effect from this version. It also updated the bundled Claude Code CLI to version 2.1.246.

Two releases share the date 2026-08-25, so the date alone does not show whether custom rates apply; the last digit of the version number does.